# How to tune thinking and effort without losing Claude's prompt cache

Prompt caching on the Claude API reuses a prompt prefix in three ordered levels: `tools`, `system`, then `messages`. Invalidating one level also invalidates those after it. Reasoning settings can reach these levels, so follow these steps in a long conversation.

**1. Choose the thinking configuration at the start.** The thinking mode, plus `budget_tokens` in extended mode, becomes part of the rendered prompt. Any later change costs the messages cache on every model. Whether it also costs the tools and system caches is model-specific and depends on whether the model renders the configuration before them.

**2. Treat `output_config.effort` as a possible cache breaker.** A new effort value can invalidate message blocks, and some models lose tools and system caches too. One edit is safe: stating the model's default explicitly is the same as leaving the field out.

**3. Use per-message effort where the model supports it.** On those models, place the effort change in a `role: "system"` message inside `messages`. The prefix already cached stays intact.

**4. Know how your model treats earlier thinking blocks.** These blocks hold Claude's reasoning from previous turns. When non-tool results are passed to a request with thinking, the outcome depends on the model:

- Every Claude Fable and Claude Mythos model, Claude Haiku 5.5, Claude Sonnet 4.6 and later Sonnet models, and Claude Opus 4.5 and later Opus models preserve thinking blocks by default. Their cache remains valid.
- All other models have the previously cached thinking blocks stripped from context, and messages after those blocks are removed from the cache. Tools and system stay cached.